**Where exam and voucher questions belong**

Scheduling a Claude certification exam, getting access to one, using a voucher, or asking about a credential earned by exam are not Claude Academy matters. Eligibility is also restricted: only companies in Anthropic's partner program can take part, and they do so through the partner training site at anthropic-partners.skilljar.com. All four kinds of question concern the certification program whose exams come from Pearson and whose credential is issued through Credly.